**What does `/brand-voice:enforce-voice` actually do, and what do I type after it?**

`/brand-voice:enforce-voice` is a slash command in the Brand Voice plugin, which Tribe AI built for Claude Cowork. Its description reads "Apply brand guidelines to content creation." You follow the command with a content request, and its argument hint is `<content request>`:

```
/brand-voice:enforce-voice <content request>
```

The command's instructions have Claude load your brand guidelines and apply them to whatever request you supplied as the argument. The request describes the piece you want written, and the guidelines govern how that piece should sound.